**Readiness checklist for an enterprise agent**

Alexander Bricken's article for Anthropic, "Don't let infrastructure slow down your agent build" (December 14, 2026), offers nine questions that quickly show how far an agent is from production-ready.

- Can the agent read realistic data today in an eval environment without touching prod, and can it retrieve production data?
- Will a test case have identical inputs if it runs twice, a week apart?
- Does moving from eval to production require changing the agent itself?
- Can someone other than the agent's author start a full evaluation run?
- Is there an approved place to deploy, with a reviewed network policy?
- For a test case that failed last week, can the team open the transcript and name the agent version that produced it?
- Do the experts know how many test cases to write, in what format, and by when?
- Are the security and compliance requirements in writing?
- How much agent traffic can each live system handle?

Two answers trace directly to requests that the article places in week one. Opening last week's transcript, the record of a run's tool calls and decisions, relies on an observability platform. That request covers approved transcript storage, a policy on who can view transcripts and for how long they're kept, and somewhere to host the platform. Compliance and platform teams usually own it. Judging the sensitivity of transcripts and winning deployment approval can slow it.

The question about written requirements matches the request to security, compliance and audit teams for a list of information security, privacy and audit requirements, covering the agent and each component, before design or production-grade building begins. Requirements scattered across several teams can delay that list.